**Design note: what a customer-managed key covers in Security posture attestations**

*Context.* Our organization has set up customer-managed encryption keys (CMEK) and also records attestations on the Security posture page in claude.ai. An attestation states how we stand on a security control. Anthropic stores each control's latest one in two parts: the fields, such as the value and dates, and the comment, which is a written answer saved with it.

*Coverage.* The two parts are treated differently. Under CMEK, the comment is stored encrypted with our key. The fields are stored as well, but our key does not encrypt them. Any description of our setup should name the part it refers to.

*Timing.* Setting up the key and the key taking effect can be separate moments, because the key might not apply immediately. A comment saved before the key takes effect stays under Anthropic's key. That includes a comment written after setup, in the gap before the key applies.

*Retention.* CMEK changes which key encrypts the comment, and it does not reduce how long the fields or a saved comment are stored. The same retention statement is true of zero data retention (ZDR) for Claude Code, where both parts are stored, and of a HIPAA-ready Enterprise plan.

*Interaction with other settings.* Having CMEK does not guarantee that comments can be written. Some data-handling settings, such as those of a HIPAA-ready Enterprise plan, can prevent an organization from saving them. Such a setting applies even alongside CMEK or ZDR for Claude Code. In that case the Security posture page has no comment box and requests no answer from the person attesting.